Advisor-side prompt caching in Claude Managed Agents (beta) happens without configuration. The advisor is the model that a session's primary thread consults mid-turn, and the platform handles caching for those consultations on its own. The `advisor` member of the `multiagent` block has exactly two fields, `type` and `model`, and no `caching` field:

```json
{"type": "enabled", "model": "claude-opus-5-6"}
```